**Mid-conversation system messages and the prompt cache**

A mid-conversation system message is a `role: "system"` entry appended to `messages` in the Claude Messages API, on supported models such as Claude Opus 5.6. It places a new instruction at the end of the history, so the existing prompt cache entry still matches and only the added message is processed as fresh input. Editing the top-level `system` field behaves differently: any change, even one appended sentence, misses the cache for the system prompt and every cached message after it.

```json
{"role": "system", "content": "From now on, write all SQL as parameterized queries."}
```